**Sometimes 400, sometimes 404 when I set `organization_id` on the Plugin installation settings list. What distinguishes them?**

On `GET /v1/organizations/plugins/{plugin_id}/installation_settings` in the Plugins API for Claude Enterprise organizations, a 400 signals a format problem: the `organization_id` value is neither a UUID nor an ID prefixed `org_`. A 404 tied to `organization_id` has three possible causes. The organization is not a child of the key's parent organization, the Plugins API is not available in that organization, or a key restricted to its own organization passed another organization's ID. Only `read:org_audit` or `read:compliance_org_data` keys created for all of a parent's linked organizations can name a child. Separately, this path also returns 404 for a member-owned Plugin.